A person's typed words belong in a user message when an app uses auto mode with the Claude Agent SDK for TypeScript. The reason was spelled out in version 0.3.347: the auto mode check that the API itself runs never receives `classifierContext`, so text placed only there is not seen by that check. The warning was added to the description of `classifierContext`.